Noura Haddad runs IT for a mid-sized architecture firm. A colleague stops by her desk and asks why people keep mentioning a new version of Claude, and whether the firm will soon have yet another separate tool to learn and support. She wants a one-sentence answer she can repeat in the hallway.

The thing her colleague heard about is unified Claude. It brings chat and Cowork together in one experience, so it joins two things instead of adding a separate one beside them. The sentence she can repeat is: "Unified Claude puts chat and Cowork in a single experience."

If the firm decides to adopt it, Claude Academy has a collection called "Move your organization to unified Claude," which guides Enterprise Owners, admins and security teams through the move in four stages, from first read to full rollout.